**A flag filled from an empty variable**

Beatriz launches her company's self-hosted runners for Claude Code from a deployment template that ends with `--release-idle-session-min` followed by a variable. On one host the variable came through blank, and a new warning showed up at startup.

Claude Code 2.1.318 (November 4, 2026) added that startup warning to the self-hosted runner. It covers two cases, which have different effects:

- When `--release-idle-session-min` is the last argument and has no value, the flag is ignored.
- When its value consists only of spaces, it is read as `0`.

The release changed neither behavior. A trailing flag with no value was still ignored, and a value of only spaces was still read as `0`; only the warning was new. Beatriz should look at the command line her template produced, work out which case she hit, and supply the value she intended.